Compositing several video streams, recording in a custom format, running AI/ML processing on video, or applying custom effects are all things a Windows app built on the Zoom Video SDK can do on one particular rendering path. That path also offers full access to raw YUV frames. The partner-built Zoom plugin in Anthropic's knowledge-work-plugins repository names these five points, in its Windows Video SDK guide, as the advantages of the Raw Data Pipe, where the app rather than the SDK renders the video.